**Self-hosted Agent Proxy on a VM under systemd. Where does the request hook go, and with which permissions?**

Two steps install the request hook, the executable named `request` that can block or answer requests:

1. Add the `SELF_HOSTED_AGENT_PROXY_HOOKS_DIR` environment variable to the proxy's unit, which is its systemd service file. The variable names the hooks folder, such as `/etc/agent-proxy/hooks`.
2. Install `request` in that folder with mode 755 and ownership `root:root`. Give the folder itself mode 755 and `root:root` as well.

Those permissions let the proxy's account run the hook while preventing it from changing the hook. The self-hosted Agent Proxy looks for the hook only once, at start, so have both steps done by then.